**Q:** With a Google service account key in Claude Tag, whose identity does Google see? Can I just type a coworker's address somewhere to change it?

**A:** By default, Claude acts as the service account. A `gcp_service_account_key` credential has an optional `subject` field inside `auth` that changes this: set it to the email address of a Google Workspace user, and Claude acts as that user.

Typing the address isn't enough, though. The service account must have domain-wide delegation before `subject` can be used, and a Google Workspace administrator is the one who grants it. Arrange that first, or omit `subject` and stay with the service account's identity. The Claude Tag API that manages these Bundle credentials is in beta and for Claude Enterprise organizations only.